"I registered my function, so where does this per-tool switch go?" asks a freelancer building an invoice drafter in Go. Claude fills line items by calling a function, and the freelancer's list of tools seems to have no slot for the setting.

The setting is `EagerInputStreaming`, and the code uses the Claude API Go SDK's streaming tool runner (beta), which builds messages and runs tool calls. The runner's tools stay in the `[]anthropic.BetaTool` slice passed to `client.Beta.Messages.NewToolRunnerStreaming`. The field goes in a second place: the request, a `BetaMessageNewParams` here called `params`, also gets a `BetaToolParam` in `params.Tools`. That entry sets `EagerInputStreaming` and carries the same tool's `Name()`, `Description()` and `InputSchema()`.

One duty comes with it. The runner doesn't validate input against the schema, so the line-item tool's handler, the code that runs on each call, has to check what it receives.